`balanceFactor` is a field on each sub-transaction in TRES Finance transaction data, where a sub-transaction is an entry in `children[]` that represents one token movement. The field records direction. A value of `1` marks an inflow, and a value of `-1` marks an outflow. The `tres-tx-story` skill in the TRES Finance plugin for Claude Code extracts it for every child when parsing a transaction.